Registration order determines how Anthropic SDK middleware nests. A middleware is a function that intercepts a request and its response: its "before" code precedes the call to the next handler, and its "after" code follows that call. Each middleware wraps the one registered next, which makes the earliest one the outermost layer. In this Python client, `first` starts ahead of `second` on the way out and finishes last on the way back.

```python
from anthropic import Anthropic

def first(request, call_next):
    print("first: before")
    response = call_next(request)
    print("first: after")
    return response

def second(request, call_next):
    print("second: before")
    response = call_next(request)
    print("second: after")
    return response

client = Anthropic(middleware=[first, second])
```